**`isError: true` in MCP tool results**

`isError: true` marks a Model Context Protocol (MCP) tool result as a tool execution error. In specification version 2026-07-28 this category covers API failures, input validation errors (a date in the wrong format, a value out of range), and business logic errors. The result carries actionable feedback that a language model can use to self-correct and retry with adjusted parameters:

```json
{
  "jsonrpc": "2.0",
  "id": 4,
  "result": {
    "resultType": "complete",
    "content": [
      {
        "type": "text",
        "text": "Invalid departure date: must be in the future. Current date is 08/08/2025."
      }
    ],
    "isError": true
  }
}
```